Fatima, a developer at an agency on the Claude Team plan, has finished a plugin and wants it in the public catalog that people browse on claude.ai. Her company pays for Claude, so she assumes her account is enough to send it in.

Anthropic's directory, the catalog of plugins and connectors on claude.ai and in Cowork, sets two conditions on who submits. Every submitter needs a paid claude.ai plan. On Team and Enterprise plans there is a second requirement: the person also needs a role that can submit, such as Owner.

Fatima should confirm her role before preparing anything else. If hers can't submit, someone at the agency who holds such a role, for instance an Owner, makes the submission through the developer portal at claude.ai/directory/manage.